Spotting gaps in the evidence and drafting sections grounded in a researcher's own material are two things Anthropic says Claude does once it is connected to the files and databases the research relies on. The company also says that context is held across a long conversation. Anthropic's higher education page calls this offering Claude for Research Labs.